**Q: I want our staff to know they should ask our own IT desk when they get stuck with Claude. Is that what support contacts are for?**

No, that's a different setting. In a Claude Enterprise organization, support contacts control who can reach Anthropic's human support team, so they govern access to help from outside your company. To tell members whom inside your organization to contact for help with Claude, use the internal help contact setting. For your case, that's the one that points staff to your IT desk. If you also want the IT team to be able to open tickets with Anthropic's human support, a Primary Owner or Owner can designate their group under Support contacts.